# Comparison: the four batched Knowledge Graph calls for a math lesson

Once a math standard has been resolved in the Learning Commons Knowledge Graph, the `k12-lesson-differentiation` skill (anthropics/k12-teacher-skills) has Claude issue four further calls in one parallel batch, each with its full parameters. They can travel together because each depends solely on the standard's identifier, `caseIdentifierUUID`. The Illustrative Mathematics materials lookup is a separate step and is not batched.

```
find_standards_progression_from_standard(caseIdentifierUUID, direction="backward")
find_standards_progression_from_standard(caseIdentifierUUID, direction="forward")
find_misconceptions_for_standard(caseIdentifierUUID, subject="Mathematics")
find_learning_components_from_standard(caseIdentifierUUID)
```

| Call | What is extracted | Treatment | Note |
|---|---|---|---|
| Backward progression | One primary prerequisite standard | Verbatim | It grounds the Below tier. |
| Forward progression | One primary forward standard | Verbatim | It grounds the Above tier. |
| Misconceptions | The 3 most relevant | Student behavior and teacher move only, reworded | With no results, 3 are drafted from training knowledge. |
| Learning components | Up to 5 sub-skill descriptions | Used to verify rule R2 | It is marked optional, for the teacher plan. |

The calls differ most in how their text is handled. Progression standards are carried over word for word, whereas misconceptions are cut down to two elements and rewritten in Claude's own words.

They also differ in weight. Skipping either progression direction counts as a critical failure under the skill's rules. The learning-components call serves as a check: R2 requires that all components of the standard appear across all tiers, which are the below-, at- and above-proficiency versions of the lesson.